**Q: New to Claude Cowork. Where do I click to make a project?**

Look in the left navigation panel for Projects, then click the "+" button. If you see "New" there, click that. Claude Cowork then offers three ways to create a classic project:

1. **Start from scratch** sets up a new folder with instructions and files.
2. **Import from project** builds the Cowork project from an existing Claude chat project.
3. **Use an existing folder** takes a folder on your computer as the project's context.

With nothing to bring along yet, choose "Start from scratch." Projects in Cowork need the latest version of Claude Desktop, so update at claude.com/download if you're behind.